**`resolve-library-id` (Context7 tool)**

`resolve-library-id` is one of two tools listed in the README of the Context7 plugin for Claude Code, which Upstash maintains. It searches for libraries and returns two things: identifiers that are compatible with Context7, and the versions that are available. An identifier of this kind, also called a library ID, looks like the following example for Next.js:

```
/vercel/next.js
```

The plugin's other listed tool, `query-docs`, fetches the documentation itself.